After `write_file` fails partway through a sequentially executed batch, an application might decide against running the next tool call from that Claude API turn. The call that never ran must get a `tool_result` anyway. Its content explains the skip in a few words, and the block is flagged with `is_error` set to `true`.

```json
{
  "type": "tool_result",
  "tool_use_id": "toolu_02",
  "is_error": true,
  "content": "Not executed: the preceding write_file call failed."
}
```